**How to Trace Deals Back to Ad Campaigns with Windsor.ai for CRM & Pipeline**

Windsor.ai for CRM & Pipeline, a plugin in the Claude marketplace, exists to show which campaigns a user's deals came from. It does this by connecting a CRM (customer relationship management system), ad accounts and Google Analytics 4 (GA4) to Claude through Windsor.ai. Three of its slash commands look at the link between advertising and sales at different levels, and they can be used from the broadest view to the narrowest.

**Step 1: See the whole path.**

```
/full-funnel
```

This command lays out six stages: impressions, clicks, GA4 sessions, leads, deals and won deals. It gives the rate between each step and the next.

**Step 2: Compare ad platforms.**

```
/ad-spend-to-revenue
```

Here the unit is the platform. Spend on each one appears beside the leads, deals and won revenue that the CRM attributes to it, along with cost per lead and return on ad spend.

**Step 3: Go down to individual campaigns.**

```
/cost-per-lead
```

Despite its name, this command returns three costs for every ad campaign: per lead, per opportunity and per won deal. Campaigns are matched to CRM contacts by UTM campaign, the campaign label carried in a link's tracking parameters.

Cost per lead therefore appears in two of these reports: per platform in `/ad-spend-to-revenue` and per campaign in `/cost-per-lead`.